`references/example-plugins.md` is a reference file of the create-cowork-plugin skill, which belongs to the cowork-plugin-management plugin in Anthropic's knowledge-work-plugins GitHub repository. It lays out three complete plugin structures at different levels of complexity. The minimal one holds a single skill, the standard one pairs skills with MCP, and the full-featured one uses skills, agents, hooks and MCP. The file says to use the three as templates when implementing a plugin in Phase 4 of the skill.